**Why two reminders can take extra round trips with Claude**

Suppose a user asks an application built on Claude to set two reminders for one date. The developer may see a first `set_reminder` call arrive alone, send back its result, and then receive a second call in a later message. Both operations could have been done simultaneously, so the additional exchange is unnecessary. This one-call-at-a-time habit is the problem with multiple tool calls that the Claude Academy course "Claude with Google Cloud's Vertex AI" describes. The course says Claude often behaves this way and gives no model version.